**Q: With Anthropic's Frontend Design plugin installed, do I have to invoke it by name every time I want UI work done?**

No. The README for the Frontend Design plugin, which lives in Anthropic's `claude-plugins-official` repository, says: "Claude automatically uses this skill for frontend work." The skill it refers to is the one the plugin supplies. By the README's account, then, Claude picks it up on its own when the job is frontend work, without the user calling it by name. The README's usage examples fit this, since they are ordinary requests with no command or plugin name in them, such as "Design a settings panel with dark mode".